What a product is and who it is for should be answered in the opening sentence of its description. After that come the concrete details, namely its dimensions, its compatibility, the contents of the box and how long it lasts, and last comes whatever truly sets it apart. That three-step order is how Claude is told to rewrite product descriptions during a catalog refresh, the bulk listing pass in the `seo-ai-visibility` skill of Anthropic's Small Business plugin.